# Questions and answers: what changes fast mode in the middle of a Claude Code session?

Fast mode, toggled with `/fast` in Claude Code, runs supported Opus and Fable models faster for a higher per-token cost. Per-session opt-in is the configuration that resets it each session.

**I switched to Opus 4.7. Is fast mode still on?**
No. Most unsupported models turn it off. Returning to a supported Opus model restores it if your saved preference is on. Under per-session opt-in, you run `/fast` yourself.

**Does Opus 4.8 work the same way?**
It doesn't on the Anthropic API. Fast mode survives the switch, or returns when the saved preference is on and per-session opt-in isn't set, and requests fail while it is on. `/fast off` gives you Opus 4.8 at standard speed.

**Why did it turn off on Fable 5.2?**
A switch to Fable 5.2 disables fast mode unless you enabled it while using that model. Run `/fast` on Fable 5.2. Without per-session opt-in, that choice holds across sessions on the Anthropic API until you turn fast mode off or enable it with another model.

**How soon does turning it off affect work in progress?**
The running turn, subagents, and in-process teammates drop to standard speed at their next model request. Before v2.1.354, the turn and its subagents could finish in fast mode.

**And turning it on?**
A turn that began at standard speed is not accelerated; fast mode starts with your next turn. A turn that began in fast mode regains it at its next request. If enabling fast mode also switches your model, the running turn's next request uses the new model.